Jonas, a hydrologist, is testing an Agent Skill that turns river-sensor exports into reports. The final reports look fine. Then he opens the execution traces, the records of what the agent did on each run, and sees that it wrote a fresh parser for the same file format in every test case.

Comparing traces across test cases is the right habit when iterating on an Agent Skill. If the agent independently reinvents the same logic each run, such as building charts, parsing a specific format, or validating output, that is a signal to write a tested script once and bundle it in the skill's `scripts/` directory.

Jonas writes the parser, tests it, and saves it as `scripts/parse_sensor.py`. He then adds a step to `SKILL.md`, the skill's instruction file, telling the agent to run that script on each export.